Marcus administers Claude Desktop for a publishing house on a third-party deployment, where the models come from an outside provider. His internal guide tells editors to use `sonnet`, and he wants to decide himself which model that short name points to instead of finding out after each update.

The control for this is `anthropicFamilyTier`. Claude Desktop v19.39161.7 (2026-12-21) moved `opus` to Opus 5.6 and `sonnet` to Sonnet 5.6 with all providers and most gateways, apart from some Amazon Bedrock and Bedrock Mantle cases. To choose the model behind either name, an administrator set `anthropicFamilyTier` on an entry in `inferenceModels`, the setting that lists a deployment's models.

Marcus should check his list before editing anything. If `inferenceModels` holds only older versions, the change to Opus 5.6 and Sonnet 5.6 left it unaffected.